**Q: I'm a product designer, and a friend said DoorDash actually asked its designers to ship code. What happened with that?**

DoorDash set goals for its designers to start shipping code to production. Co-founder and CTO Andy Fang said this was part of encouraging functions adjacent to software engineering to adopt Claude. He discussed it in an Office Hours conversation with Boris Cherny, creator of Claude Code at Anthropic. Fang's assessment was mixed but positive: "It didn't go 100% smoothly, but I think directionally it was very good." The benefit he identified was that the goals forced designers to think about how to get directly embedded in the software development process.